Fabricated terminology codes are failure mode 3 in the catalog kept by clinical-note-extract, Anthropic's clinical note extraction skill in the anthropics/healthcare repository. The term covers SNOMED, CUI, MeSH, MedDRA or ICD identifiers that the model emits in a syntactically well-formed shape but that either do not exist or exist and map to the wrong concept. Two guards apply together: Rule 4, never emit a code, and the validation pass that the orchestrator performs on the workers' output.